# Decision guide: which control decides who can invoke Claude Tag?

Claude Tag puts Claude in a connected Slack workspace. When you want to decide who may call on it there, the right control depends on your goal and your Claude plan.

| Your goal | Plan | What to do |
| :- | :- | :- |
| Let the whole workspace use Claude in channels | Team or Enterprise | Keep the default |
| Admit only people with a Claude account in your organization | Team | Have an Owner use **Restrict to your organization** |
| Admit only members with a particular role | Enterprise | Have an Owner use **Restrict to roles with Claude Tag access** |
| Filter Slack messages to Claude with network-level controls | Enterprise | The IP allowlist and tenant restrictions don't do this |

Keeping the default means broad access. Any person in the connected workspace can invoke Claude in channels, including people who have never had a Claude account.

The Team plan setting checks for an account in your Claude organization, and it carries one exception: it limits Claude outside Slack Connect channels only.

With the Enterprise plan setting, the deciding factor is a capability named **Claude Tag in Slack**. Members whose role grants it can use Claude in Slack, and members whose role doesn't are excluded.

Network-level controls are the wrong tool for this question. The Enterprise plan includes an IP allowlist and tenant restrictions for your Claude organization, but messages sent to Claude in Slack fall outside what they cover. To narrow Slack access on Enterprise, use the role-based setting.